You may want code reviews in Claude Code to start only when you type `/code-review` yourself. Otherwise, Claude can launch the skill after a plain-language request, and a session-scoped scheduled task can launch it too. One setting blocks both of those routes and leaves the typed command working. It is the value `user-invocable-only` for the `code-review` key under `skillOverrides`, placed in a settings file, for example `~/.claude/settings.json`:

```json
{
  "skillOverrides": {
    "code-review": "user-invocable-only"
  }
}
```